**An empty `resources` list when browsing an MCP directory**

An empty `resources` list accompanied by an `error` field saying directory listing isn't enabled means the feature is off for that session, since not every session has it. Where it is on, the call returns one level of a directory resource on an MCP (Model Context Protocol) server: direct children only, with no recursion. The server must also have declared that it supports directory listing. The TypeScript Agent SDK tool behind this is named `ReadMcpResourceDirTool`, and its `ReadMcpResourceDirInput` takes two required strings.

```json
{ "server": "<server name>", "uri": "<directory resource URI>" }
```